**Q: Everyone on my team clones our repo to a different location. Do my `cwd` patterns for Claude Code plugin suggestions need each person's full path?**

They don't, as long as the session runs inside a git repository. The `cwd` signal, a list of glob patterns under `relevance.signals` in a plugin's `marketplace.json` entry, is always matched against the session's working directory as an absolute path. Inside a git repository, Claude Code also matches each pattern against the working directory's path relative to the repository root. A pattern such as `infra` therefore matches a session started in the repository's `infra` folder wherever the clone lives. Outside a git repository, only the absolute path is available.

Matching is forward-slash normalized and case-insensitive, so write patterns with forward slashes and don't add entries that differ only in capitalization.